**Sample values in a Get User Profile response**

The example response of Get User Profile, a beta Claude API endpoint, gives sample values for a user profile's fields. There, `type` is `"user_profile"`, `access_type` is `"application"`, `enforcement_status` is `"unrestricted"` and `enforcement_actions` is an empty array. Both `created_at` and `updated_at` hold timestamps. The excerpt shows only these fields:

```json
{
  "access_type": "application",
  "created_at": "2026-03-15T10:00:00Z",
  "enforcement_actions": [],
  "enforcement_status": "unrestricted",
  "type": "user_profile",
  "updated_at": "2026-03-15T10:00:00Z"
}
```